# The traditional tool calling loop in the Claude API

In traditional tool calling, Claude asks for a tool, the application runs it, and the result travels back to Claude in a new request. The Claude Cookbook tutorial on programmatic tool calling (PTC), published November 24, 2025, implements this pattern with the Anthropic Python SDK as a baseline function named `run_agent_without_ptc(user_message)`. The function puts the user's text into a `messages` list, enters a `while True` loop, sends one request per pass, and lets `response.stop_reason` decide the next step.

```python
import anthropic
from anthropic.types import TextBlock
from anthropic.types.beta import BetaTextBlock

client = anthropic.Anthropic()
MODEL = "claude-sonnet-4-6"

messages.append({"role": "user", "content": user_message})
while True:
    response = client.beta.messages.create(
        model=MODEL,
        max_tokens=4000,
        tools=tools,
        messages=messages,
        betas=["advanced-tool-use-2025-11-20"],
    )
```

Here `tools` is the list of tool definitions. Every pass uses the same arguments: the model `claude-sonnet-4-6`, a `max_tokens` of 4000, the tools, the growing conversation and the beta name.

The stop reason leads to one of three branches.

- **`end_turn`** closes the loop. The answer is the text of the first text block, or `None` when the response has none:

```python
final_response = next(
    (block.text for block in response.content
     if isinstance(block, (BetaTextBlock, TextBlock))),
    None,
)
```

- **`tool_use`** means Claude requested one or more tools. The function runs them, adds their results to `messages`, and goes around again.
- **Anything else** counts as unexpected. The function prints the stop reason and leaves the loop. It returns the first text block if there is one, and otherwise the string `f"Stopped with reason: {response.stop_reason}"`.

Only `tool_use` produces another request. Both of the other branches return from the function.